Promoting participation in studies and helping achieve research objectives are the benefits attributed to an NIH-issued Certificate of Confidentiality. With one, an investigator or anyone else who can access research records may refuse to disclose identifying information about research participation in a legislative, administrative, criminal, civil or other proceeding at the local, state or federal level. The claim comes from example text, marked "if applicable," in Section 10.1.3 of the FDA protocol template in the clinical-trial-protocol skill in anthropics/healthcare.